To be forgiving, the developer of a theater box-office agent snaps any off-screen click to the nearest edge pixel. One of those edges holds the ticketing window's close button.

A driver for the beta computer toolset in the Anthropic TypeScript and Python SDKs, meaning a `BetaAbstractComputerToolset20260801` subclass, should reject such a point instead. Pulling it into range clicks a spot Claude never chose. Throwing `ToolError` refuses the call with a message that Claude reads, and Claude can send a corrected call. TypeScript imports it from `@anthropic-ai/sdk/helpers/beta/toolsets`; Python raises it after `from anthropic.tools import ToolError`. The bounds are those of the screenshot.

```typescript
import { ToolError } from "@anthropic-ai/sdk/helpers/beta/toolsets";

function checkPoint(coordinate: number[]): void {
  const [x, y] = coordinate;
  const width = 1280;
  const height = 720;
  if (x < 0 || x >= width || y < 0 || y >= height) {
    throw new ToolError(`[${x}, ${y}] is outside the ${width}x${height} screenshot`);
  }
}
```